A summarization system built on Claude benefits from repeated rounds of testing and adjustment, and the tests themselves can need fixing. In one recorded run comparing Claude 3.5 Sonnet and Claude 3 Haiku, a `contains` check failed often, probably because some documents lacked the information required in the XML tags, so the check needed refining. That example comes from "Summarization with Claude", the August 2024 Claude Cookbook guide, whose best practices include evaluating and refining the approach regularly.